# Briefing: ground rules for Claude Code in "Ship Your First Managed Agent"

**Context.** The repository anthropics/cwc-workshops on GitHub contains a Claude Managed Agents workshop called "Ship Your First Managed Agent". The participant pastes a prompt for each part and afterwards talks to the resulting agent, while Claude Code does all the coding. The rules that Claude Code works under are in the project file `ship-your-first-managed-agent/CLAUDE.md`.

**Shared API key.** A whole room of participants may be using one API key, so each person's cloud resources have to be kept apart. The file therefore allows resources to be created only through `state.sync(...)`. Every `name=` argument takes `state.name(...)`, and every `metadata=` argument takes `state.owner()`.

**The key itself.** Claude Code must never print, log or paste the API key. The key also must not go into a prompt, an event or a resource.

**Removal of resources.** Claude Code is told not to delete or archive anything through the API itself. The workshop provides a script that does this safely:

```
python cleanup.py
```

**Files that may change.** Claude Code edits `agent.py`, and when asked it also edits the optional prompt, memory-seed and skill files. Four files are fixed: `provided.py`, `state.py`, `check.py` and `cleanup.py`.

**The answer key.** The `solutions/` directory holds the answers, and opening it is forbidden. Claude Code is directed instead to the comments on the stub functions in `agent.py` and to the installed `anthropic` package.